Fast mode in Claude Code, a high-speed configuration with a higher cost per token, persists by default on the Anthropic API. Once a user turns it on in an interactive session, it stays on in later sessions on a supported model. Fable 5.2 has an extra condition: fast mode persists on that model only if the user turned it on while using Fable 5.2. The `fastModePerSessionOptIn` setting changes this default so that each session starts with fast mode off.